No `status` field appears on one of the result blocks in Anthropic's async tool loop example for the Claude Messages API. Running results carry `"status": "running"` and failures carry `"status": "failed"`, but when the background work completes normally, the example sends only `type`, the original `tool_use_id`, and `content` with output such as "api: 227 passed, 1 failed (test_login)". That three-field `tool_result` block is the final result of a successful call.